**Q: Doesn't the Third Bridge plugin come with a whole set of tools, one for each kind of query?**

No, it lists just one. The Third Bridge plugin in the Claude marketplace on claude.com shows a single entry under its tools, named `third_bridge_content_query`. No other tools appear on the listing. The plugin as a whole, tagged "Expert-led enhanced insights", is meant for querying Third Bridge's Library of expert content and data, so that context and insights from industry experts can be brought into financial and business analysis.